The Bitly plugin's listing in the Claude marketplace carries a warning: "Only use plugins from developers you trust." The listing gives the reason directly after it. Anthropic does not control which tools developers make available. Anthropic also cannot verify that those tools will work as intended, and it cannot verify that they won't change.